**Q: I'm browsing the Zoom plugin in Anthropic's knowledge-work-plugins repo. Is there anything in it that collects the questions people keep asking about the Zoom Video SDK?**

Yes. The Zoom plugin, which lives at `partner-built/zoom-plugin` in Anthropic's knowledge-work-plugins GitHub repository, has a `video-sdk` skill with a reference file titled "Forum-Derived Top Questions (Video SDK)". The file is at `skills/video-sdk/references/forum-top-questions.md` inside the plugin. It describes itself as a checklist of what developers repeatedly ask about the Zoom Video SDK. Its topics cover routing questions to ask first, signatures, lifecycle ordering, rendering and events, UI Toolkit questions, and React Native and Flutter questions. For several of these topics it lists the common asks along with a pattern for answering them.